**Q: Newer models only add features, correct? I planned to move everything to the 5.6 generation without checking.**

Check first, because Claude Opus 5.6 and Claude Sonnet 5.6 both lack three things:

1. **Fast mode.** Treat it as absent unless Anthropic's docs list it for the model.
2. **300K batch output.** It isn't offered on either model, whose max output is 128K.
3. **The `computer_20251124` computer use tool.** It is unavailable on these two models even on Amazon Bedrock.

The Bedrock point is easy to miss because other models differ. Claude Fable 5.2, for instance, returns a 400 for `computer_20251124` on every platform except Amazon Bedrock. Opus 5.6 and Sonnet 5.6 have no such exception.